**What a missing `compose.config.yaml` does**

`compose.config.yaml` holds your settings for self-hosted Claude Managed Agents on Docker Compose. A server started without your copy uses default settings and prints no warning. The file needs attention when `keep-names.sh`, the script that records database and volume names during an upgrade, failed or never ran on the first attempt. In that case, run this from the old Compose directory, substituting the full path of the new one:

```bash
cp compose.config.yaml "<new-directory>/"
```

The copy overwrites the new directory's file, so make your edits for the new release again afterward.